`no environment ID` is a `start.sh` message in the self-hosted sandbox demos of anthropics/claude-quickstarts that can appear even though `ant apply` ran and now reports `Everything is up to date`. The cause is that `ant apply` was first run from another directory, such as the repo root, so `claude-lock.json`, the file recording the created resource IDs, lives there. Later `ant apply` runs walk up the tree and adopt that file. The demo scripts only read the lockfile beside them.